The `ad-fatigue` skill, included in the Supermetrics Ads & Marketing Analytics plugin in the Claude marketplace, checks for creative fatigue. It looks across Meta, TikTok, LinkedIn and other connected ad platforms for ads whose frequency is rising while their CTR (click-through rate) is falling, since those ads need a creative refresh. The skill is analysis only, and a request mentioning "ad fatigue" is one of its listed uses.